Having just installed a litigation tool, the sole in-house lawyer at a software startup does not want to re-explain his company's approach on every case, or lose his setup at the next update. In the `litigation-legal` plugin from Anthropic's anthropics/claude-for-legal repository, the first run deals with both concerns:

```
/litigation-legal:cold-start-interview
```

This interview writes the house practice profile, which covers risk calibration, landscape and house style. The profile is persistent across every matter, so his answers carry over to each new case. The configuration is stored at this path:

```
~/.claude/plugins/config/claude-for-legal/litigation-legal/CLAUDE.md
```

That configuration survives plugin updates, so installing a newer version of the plugin leaves his profile in place.